An overnight data-migration agent for a library catalog is still contacting an old vendor's server an hour after the developer took that server off the permitted list. The edit was saved correctly, but the job had started before it. In Claude Managed Agents (beta), a session that is already running can keep the old limits until it ends, even after you tighten its environment, the configuration whose `networking` settings, such as `allowed_hosts`, decide which hosts a cloud sandbox can reach.

Tightening therefore takes two further steps. Start new sessions, and stop the ones that were already running when the change was made. The developer stops the overnight migration session and launches a fresh one on the tightened environment, instead of waiting for the long job to finish under the earlier limits.